**We deleted our old Anthropic organization ages ago. How can EFS Test setup still complain about "Another organization's External Storage"?**

Storage destinations that belonged to a deleted organization can still be counted by that check, so the deletion doesn't rule it out. An External Storage is Anthropic's record of a bucket, not the bucket itself. When you test an Amazon S3 bucket as customer-owned storage for Enterprise Frontier Safeguards (EFS, in beta), the check with that message fails in two situations. One is that a different Anthropic organization has used some part of the same setup. The other is that the bucket name is in use in a different AWS account.